An operations lead at a retailer is setting up AI tools for her colleagues. She wonders whether several add-ons used together give anything beyond what each gives separately.

Anthropic's guide "How teams at Anthropic use Claude Cowork" describes a compounding effect from layering Claude Cowork plugins, based on its product management team. Each plugin is useful alone, the guide says, but together they are "more than the sum, because the context from one informs the others." Its example involves three plugins. A customer complaint comes in through the sales plugin, which supplies customer insights from calls and tickets. That complaint shapes the priority call in the product plugin, which covers roadmap methodology and the structure of product requirements documents. Usage data from the data plugin, which provides live analytics, grounds the call. The team gets this effect by using the plugins at the same time, in the same session.